The `cold-start-interview` skill of Anthropic's `ai-governance-legal` plugin settles one question before anything else: whether the company builds AI products or deploys off-the-shelf AI tools. The skill's reasoning is that AI governance postures "vary enormously". In its view, a company building AI products for enterprise customers has almost nothing in common with one deploying off-the-shelf tools internally, and builder obligations and deployer obligations are "nearly opposite exercises".